**Our prototype shows progress updates with Claude Mythos 5.1 on the Claude API. Production will be on Claude Platform on AWS, and I figure the model list is identical. Is it?**

It's shorter, and the gap affects you: no Claude Mythos model is listed for progress updates on Claude Platform on AWS. Progress updates are the notes that Claude writes between tool calls, and on that platform they are in beta on the Messages API for seven models: Claude Fable 5.2, Claude Fable 5.1, Claude Fable 5, Claude Opus 5.6, Claude Opus 5.5, Claude Sonnet 5.6 and Claude Sonnet 5.5.

The Claude API list has those seven plus Claude Mythos 5.2 and Claude Mythos 5.1. For production, pick one of the seven, set `thinking.display` to `"updates"`, and send the `thinking-display-updates-2026-08-18` beta.